The `page` parameter on the Compliance API local session messages endpoint, `GET /v1/compliance/apps/sessions/local/{session_id}/messages`, takes a cursor with a limited life. A walk is one pass through a session's pages, and its cursors expire 24 hours after the walk's first page. A session that was set aside because of a 503 and picked up on a later run should therefore be read again from the start, with `page` left out of the first request.